**Can Claude Code install the claude-api plugin without me memorizing commands?**

*I always forget plugin syntax. Is there a lazy way?*

Yes. Send Claude Code this sentence and it handles the installation:

```text
Install the claude-api plugin from the anthropics/skills plugin marketplace
```

The manual route takes two slash commands, in this order: register the marketplace, then install the plugin by its identifier.

```text
/plugin marketplace add anthropics/skills
/plugin install claude-api@anthropic-agent-skills
```

Note that the two names differ. The marketplace is added as `anthropics/skills`, while the plugin identifier is `claude-api@anthropic-agent-skills`. The plugin delivers the `claude-api` skill, Claude's reference material for the Claude API, which Claude Code also ships as a bundled skill.